A network administrator at a logistics company is writing the list of internal sites that should receive a device certificate in Claude Desktop. His hosts include a short name, an IPv6 address, and a site reached through a TLS-inspecting proxy.

On third-party (3P) deployments, `builtinBrowserClientCertificateHosts` (since version 5.11492.0, applied only from machine-wide device management) covers the built-in browser and preview panes. Entries use the `allowedEgressHosts` format: `host`, `host:port`, or `*.example.com` for subdomains only.

```json
{
  "builtinBrowserClientCertificateHosts": [
    "intranet",
    "[2001:db8::5]",
    "*.example.com"
  ]
}
```

IPv6 addresses go in brackets, and a single-label name such as `intranet` is matched exactly. A bare `*` admits every site, and a listed site gets the first matching certificate without asking. If the proxy asks for a certificate in a site's place, he lists that site, not the proxy.